**Q: We store only the visible text of each Claude reply in our database and rebuild the assistant turn from it. Good enough?**

Not on models with preserved thinking, such as Claude Sonnet 5.5 or Claude Mythos 5.2. The Claude API expects each assistant turn back exactly as it was returned: the full `content` array, with every block in its original order.

That includes thinking blocks whose text is empty. Nothing is missing from such a block, because the reasoning is stored, encrypted, in its `signature`.

Audit any layer that touches the response on its way to storage, since serializers, filters, and stream parsers can all break an exact round trip. One exception applies: an assistant turn that contains a `fallback` block is governed by its own rule.